BMI recorded in vitals, a medication list marked as reviewed, or tobacco status in social history does not on its own justify a quality code. Program enrollment and the payer, rather than the clinical note, decide whether G8-/G9- range quality-reporting G-codes and non-covered-item codes go on a claim, because they report quality-program participation or a coverage determination. For that reason Anthropic's `procedure-coding` skill, in the anthropics/healthcare GitHub repository, instructs Claude to leave both kinds of code out of its output.